Giving a Claude Managed Agents agent the built-in tools takes a single dictionary in the `tools` argument of `client.beta.agents.create` in the Python SDK. The dictionary states defaults in one place, for example `"default_config": {"enabled": True, "permission_policy": {"type": "auto"}}`. Settings for a particular tool go in the `configs` list, where `{"name": "web_search", "enabled": False}` is a typical entry. What identifies the whole dictionary as the built-in toolset is its `type` value, `agent_toolset_20260401`.